`user:master` is the classic Zoom OAuth scope described as "View and manage sub account's user information". Among its associated APIs are those to create, list, get, update and delete users, and to update a user's email, password, status and settings. It also includes "Get a user's token", "Revoke a user's SSO token", "Bulk update features for users" and "Switch a user's account". The Zoom plugin in Anthropic's knowledge-work-plugins repository lists it under the User category of its scope reference.